A freelance developer named Tobias has inherited a client's Cloudflare setup. He needs to see what exists, change a domain setting, add some new pieces and remove leftovers from an old project, and he is unsure which parts of the interface handle each job.

With the Cloudflare connector for Claude, he can begin by searching the Cloudflare API and its docs to find what applies. After that lookup, the connector lets him read, create, update or delete resources in his Cloudflare accounts. Those four operations line up with his list: reading shows what is there, updating handles the change, creating adds the new pieces, and deleting clears out the old ones. The resources it reaches include Workers, DNS, R2, D1, KV, Zero Trust and more, so the domain change falls under DNS.